Running `/claude-api cost-optimize`, the Claude API cost-optimization workflow, produces two deliverables at the end. The first, the cost profile and plan, sets out the starting assumptions, the token profile, and which cost levers were chosen or skipped. The second is the changes: one diff per lever, either applied and measured or left as a proposal. Spend throughout is judged as cost per completed task rather than cost per token.